**The eval merge check**

The eval merge check gates changes to Claude Code configuration (CLAUDE.md, skills, hooks) on the results of the eval suite, a set of prompts graded by checks. When a skill change drops the pass rate, it gets reviewed before it merges. Claude Academy's AI-native SDLC playbook names three governance points: the pass-rate threshold is enforced as a merge check, runs are logged so that results can be compared over time, and approval comes from the team that owns the configuration change.